**`HTTP_PROXY` and `HTTPS_PROXY`**

`HTTP_PROXY` and `HTTPS_PROXY` are environment variables that make up the system-wide method of pointing Claude Code and the Agent SDK at a proxy:

```bash
export HTTP_PROXY="http://localhost:8080"
export HTTPS_PROXY="http://localhost:8080"
```

With both set, Claude Code and the Agent SDK route HTTP traffic through the proxy. HTTPS carries a limitation. The proxy creates an encrypted CONNECT tunnel for it, so the proxy cannot see or modify request contents without TLS interception.